**Learning that someone hit the cap before they complain**

An operations engineer caps token use per user in Claude Desktop with the managed key `inferenceMaxTokensPerWindow`. She finds out that a person has reached the cap only when a frustrated message arrives, and she tallies these messages by hand.

The app can report the event itself. From Claude Desktop v20.12914.0 (2026-12-31), when a user reached the limit, the app sent `custom3p_token_limit_reached` to the organization's collector, the system that receives the app's telemetry. Two conditions apply: `otlpEndpoint` is set, and `otlpDesktopLogLevel` isn't `off`.

She confirms that `otlpEndpoint` points at her collector, then sees that `otlpDesktopLogLevel` is `off`, which would suppress the event. After changing the level, she watches the collector for `custom3p_token_limit_reached` and drops the manual tally.